**We swapped the `us` storage bucket for our Google Cloud project's Claude data controls, and the new one isn't verified yet. I assumed the region has no bucket in the meantime. Is that right?**

No. While a replacement bucket is `pending` or `failed`, the region's `effective_bucket` is the previous bucket. Every region status under `storage` in the Claude API's beta Get Google-Managed Project Data Controls response includes `effective_bucket`, whichever of the five status types it has. The field identifies the Cloud Storage bucket that the region applies now for Claude on Google Cloud's Agent Platform, through `bucket_name` and `project_number`. It is `null` when the region applies no bucket. The separate `buckets` map shows what is configured, which can differ from what is in effect.